Case studies, references and reviews come from a sequence of steps: finding happy customers, asking them at the right moment, getting their approval and producing the story. "Who's asking customers?" is how one skill description in the Claude marketplace puts the problem. The skill, which helps run, improve or set up those steps, is `customer-advocacy` in the Kowalah plugin.